**Q: ha, latest hill-climb round says my Claude app costs nothing and answers instantly. did I win**

No, you found a bug in the eval runner. In the claude-api skill's `/claude-api hillclimb` loop, a round whose row shows a `$0.00` cost or a `0.0s` latency is treated as broken measurement and not as a result.

Open that round's `results.jsonl` and look at the rows. The cost figure depends on each row's `usage` field, and the latency figure depends on `latency_s`. Rows that lack those fields count as a runner bug as well. Until the runner records them properly, the zeroes say nothing about your change, so don't present that row as an improvement.